A freelance developer named Kwame is assembling an admin dashboard for a client and keeps switching to other tabs to read how a shadcn/ui component is written and how it is used in an example. He would like his AI assistant to be able to see that material directly.

The Shadcn UI plugin in the Claude marketplace addresses this. It is a Model Context Protocol (MCP) server, and its listing says it provides AI assistants with access to four kinds of shadcn/ui material: component source code, demos, blocks, and metadata. For Kwame, the source code covers how a component is written and the demos cover examples of it, while blocks and metadata round out what the server exposes. He adds it through the "Add to Claude" button on the Shadcn UI marketplace page.